In-session effort and thinking controls were added to Cowork in Claude Desktop v1.11187.4, released on 2026-06-05. They applied to local Cowork projects and let a user adjust effort and thinking from inside a session. The release also introduced a low-disk-space warning, which appeared before Cowork downloaded the files it needs to run.